Plugin content scans in Claude Enterprise reach the Compliance API Activity Feed according to how they end. An `errored` scan is silent, while any scan finishing with `status: completed` is logged regardless of the `assessment` it gave. The logged `plugin_version` value cannot be matched to a Plugins API version ID or to any other version field. The event to look for is `claude_plugin_security_scan_completed`.